**Code review: classifying Access Transparency events in Python**

This function was submitted for a pipeline that reads Claude Platform's Compliance API Activity Feed. Access Transparency writes `anthropic_access` events there when Anthropic personnel view covered content, and `cmek_preserve` events when content is kept beyond the standard retention window.

```python
LABELS = {
    "safety_review": "viewed",
    "incident_response": "viewed",
}

def summarize(event):
    if event["type"] != "anthropic_access":
        return None
    return event["accessed_at"], LABELS[event["reason_code"]], "human"
```

**Preservation events are discarded.** A `cmek_preserve` event has the same fields as an `anthropic_access` event, so this function can accept both. For preservation, `accessed_at` holds the time the content was preserved.

**Half the reason codes are missing.** The set is closed and has four members, and Anthropic will update its documentation if it adds one. The two that are present describe views: `safety_review` is a view during a usage-policy or safety investigation, and `incident_response` is a view while investigating an incident that affects your organization. The absent pair describes preservation: `policy_violation_investigation` marks content kept during a Trust and Safety policy-violation investigation, and `csae_report` marks evidence for a child safety (CSAE) report.

**The "human" label will be wrong once preservation is included.** Preservation normally follows human review, yet an automated safety pipeline can start it too. The event shows that retention state changed and is written in either case, so the label should go.

```python
LABELS = {
    "safety_review": "viewed",
    "incident_response": "viewed",
    "policy_violation_investigation": "preserved",
    "csae_report": "preserved",
}

def summarize(event):
    if event["type"] not in ("anthropic_access", "cmek_preserve"):
        return None
    return event["accessed_at"], LABELS.get(event["reason_code"], "unknown")
```

The `unknown` fallback keeps the pipeline running if a new code is introduced.